**Two settings, one beta request: compaction in Rust**

Enabling compaction on a Claude API request from Rust takes two builder calls, and both are needed. One opts into the beta: `add_beta` with `"compact-2026-01-12"`. The other attaches a context management configuration that holds the compaction edit. That edit's type is `BetaCompact20260112Edit`, wrapped in `BetaContextManagementConfig`. All of these types, including the unprefixed `MessageCreateParams`, come from `anthropic::types::beta::messages`.

```rust
use anthropic::types::beta::messages::{
    BetaCompact20260112Edit, BetaContextManagementConfig, BetaMessageParam, MessageCreateParams,
};

let config = BetaContextManagementConfig::new().add_edit(BetaCompact20260112Edit::new());
let params = MessageCreateParams::new("claude-opus-5-6", [BetaMessageParam::user("Hi")], 16000)
    .add_beta("compact-2026-01-12")
    .context_management(config);
let message = client.beta().messages().create(&params).await?;
```